A detail-minded paraplanner notices that a household's assets minus liabilities, as reported by the planning software, land slightly off the reported net worth. She asks whether the prep document should tidy the arithmetic.

It should not. The `/pre-meeting` skill in Anthropic's Claude for Financial Advisors plugin, which assembles a client review prep document, tells Claude to quote every figure exactly as the planning platform MoneyGuide returns it. The reason given is that MoneyGuide's output is prose and already rounded.

The instruction names what is off limits: Claude is never to recompute, re-derive or re-round a MoneyGuide figure, and never to fill a gap with a figure of its own. In the paraplanner's case, the total, the assets and the liabilities each go into the document as returned, and the total is not replaced with a fresh subtraction.